Hannah owns a Claude Enterprise organization and wants only her platform group running hours-long, start-to-finish engineering jobs. In Claude Code these are dynamic workflows, on by default from June 8, 2026, and there are three controls.

On Enterprise plans with custom roles, she can grant or restrict the Claude Code dynamic workflows capability per group; this affects only members whose role is set to "Custom." That option matches her goal.

To disable workflows org-wide, she can add this to `managed-settings.json`, which holds both before and after June 8, 2026:

```json
"disableWorkflows": true
```

After June 8, 2026, an owner can also toggle Workflows off under Organization settings > Claude Code.

For each user, the more restrictive of managed settings and custom role permissions applies. If either disables workflows for someone, that person has no access, so the managed setting would block her platform group too.